**Done experimenting with Claude Managed Agents in Python. How do I tidy up the session, agent and environment, and can I undo it?**

Archive each one through the Python SDK's beta namespace:

```python
client.beta.sessions.archive(session.id, betas=BETAS)
client.beta.agents.archive(agent.id, betas=BETAS)
client.beta.environments.archive(environment.id, betas=BETAS)
```

Here `client` is your SDK client, `session`, `agent` and `environment` are the resources you created, and `BETAS` is your variable holding the value for the `betas` argument.

There's no undo, because archiving is permanent. If you plan to run more sessions with the same agent and environment, skip those archive calls and leave both in place for reuse.